Freight rates at a shipping broker depend on weight in kilograms and a three-letter port code. The Java developer wants Claude told both details, and has been pasting them into the user's message on every request.

Under the Java SDK's beta tool runner, these explanations live on the tool's input class, the class from which the SDK derives the schema. Two Jackson annotations carry them. `@JsonClassDescription` on the class supplies the description of the tool as a whole, and `@JsonPropertyDescription` on each public field describes that parameter.

```java
import com.fasterxml.jackson.annotation.JsonClassDescription;
import com.fasterxml.jackson.annotation.JsonPropertyDescription;

@JsonClassDescription("Quote a freight rate for a shipment")
static class QuoteFreight {
    @JsonPropertyDescription("Destination port code, three letters")
    public String port;

    @JsonPropertyDescription("Weight in kilograms")
    public double weight;
}
```

The class is then passed as `QuoteFreight.class` to `BetaRunnableTool.of`, together with the function that runs when Claude calls the tool.